Production database credentials set the standard for storing Compliance API keys. Both Compliance Access Keys and Console Admin API keys go in a secrets manager, and neither may be placed in SIEM forwarder configuration or source control. A Compliance Access Key can be very powerful. Irreversible deletion of chats, files, projects and code artifacts comes with the `delete:compliance_user_data` scope. Reading all chats, files, projects and session transcripts across every covered organization, including material unseen by the primary owner, comes with `read:compliance_user_data`.